Yusuf oversees the budget for an engineering department that uses Claude on the Enterprise plan. He has a total that the company must not exceed, and one senior engineer on an essential project needs more room than the others.

Granular spend controls on Claude business plans work at two levels. Admins can set a spending limit for the organization and separate spending limits for individual users. Anthropic, which announced the controls on August 20, 2025, describes the aim as staying within budget while maintaining flexibility for essential projects. Both the Team and Enterprise plans include these caps. Yusuf can ask the admin to set the organization limit to match his budget and to give the senior engineer a higher individual limit.